Agents in Claude Managed Agents are persistent: they are created once and referenced by ID afterward. That same ID is what a Java program supplies to archive one. The response carries the time of archiving, wrapped in an optional, which the caller has to unwrap. In the Java SDK's beta namespace the call is `client.beta().agents().archive(agent.id())`, and the optional field is read through `archivedAt()`:

```java
var archived = client.beta().agents().archive(agent.id());
var archivedAt = archived.archivedAt().orElseThrow();
System.out.println("Archived at: " + archivedAt);
```